If a tool only ever needs to be invoked by the model through an ordinary `tool_use` block, a Claude API request needs no caller configuration for it. That arrangement is the default, and its name is `"direct"`. A developer who wants a different set of permitted callers, for example code running in the code execution sandbox, lists them in an array on the tool's definition, and that array is `allowed_callers`. It is unavailable on `mcp_toolset` and on the wait tool, while `computer_toolset_20260801` and `browser_toolset_20260801` allow nothing beyond `["direct"]`.